A hobbyist building a home-automation script asks Claude to run it and gets one terse line about a file he doesn't recognize:

```text
ENOSPC: no space left on device, open <path>.output
```

He searches his script for that file and finds no mention of it. The file belongs to Claude Code, which saves each Bash and PowerShell command's output under its temporary directory. Before v2.1.305, a command that Claude Code couldn't start because the disk was full returned only the operating system's error text, like the line above. Later versions explain the situation with a message beginning `The command was not started`.

His script never started. He deletes unneeded files on the volume holding Claude Code's temporary directory, or restarts Claude Code with `CLAUDE_CODE_TMPDIR` set to a directory on a volume with room, and has Claude run the command again.